# Reading a 400 or 403 from a project tag key request

When a request for a claude.ai project tag key fails, the response body's `error.details.error_code` field is where an endpoint-specific code shows up. A 400 status can carry `cmek_key_disabled`, and a 403 status can carry `sandbox_egress_restricted`. Error handling should also allow for the general HTTP errors that any Claude API method may return. Those two named codes are the ones listed for Get Project Tag Key (`GET /v1/organizations/apps/project_tag_keys/{project_tag_key_id}`), in the beta Admin API for project tags available to eligible Claude Enterprise organizations.